**Async tools for Claude Managed Agents: how do I enable them, and what's the catch?**

You enable them per session. When you create the session, set `async_tools` like this:

```json
"async_tools": {"type": "enabled"}
```

Anthropic launched async tools for Claude Managed Agents in beta on December 9, 2026. With the setting on, the agent can keep working and respond to your messages while its tool calls are still running.

The catch is on your side of the integration: async tools change how your client answers tool calls. Read "Async tools in Claude Managed Agents" before turning them on, and review your tool-handling code against it.